**We run new customer interviews every few weeks. I figured I'd have to re-upload everything to Claude and rebuild our personas from scratch each round. Is there a better way?**

Yes: use a Project, Claude's persistent workspace, which suits work that develops over time. Upload your initial customer research to the Project. When you add new interviews weeks later, Claude still has access to the original data, so it can work with the old and new material together. Your personas evolve with their previous context, and you avoid starting fresh in every conversation.